**I'm new to this and want to try Claude Managed Agents from PHP. What do I install? Is it a single Composer package?**

You install two packages with one Composer command: the Anthropic PHP SDK, named `anthropic-ai/sdk`, and Guzzle, named `guzzlehttp/guzzle`.

```bash
composer require "anthropic-ai/sdk" "guzzlehttp/guzzle"
```

Once both are installed, construct the client from the `Anthropic\Client` class:

```php
use Anthropic\Client;

$client = new Client();
```

Managed Agents calls sit under the client's `beta` namespace, for example `$client->beta->agents->create` and `$client->beta->sessions->create`. Check the SDK version you end up with, too. Code that calls `::with()` on the typed parameter classes without a `type:` argument needs version 1.0.0 or later of the PHP SDK.